**My first message to Claude is huge and triggers the length limit error. Options?**

*Paid plan, code execution on, and I still get told my message will exceed the length limit for this chat.*

On paid plans with code execution enabled, Claude summarizes earlier messages automatically as a conversation grows, but rare cases such as a very large first message can still trigger the error. You have four ways forward:

- Split the content into smaller chunks and have Claude process each one separately.
- Summarize the material, or pull out the key sections, before you send it.
- Ask Claude first to identify which portions of your content are most relevant.
- Start a new conversation.